**Q: I want to hash a memory's text on my side and compare it with the hash that `anthropic_beta_bedrock_memory` reports in Terraform. What exactly gets hashed, and does the server alter the text first?**

The `content_sha256` attribute of the Anthropic Terraform provider's `anthropic_beta_bedrock_memory` data source is the SHA-256 digest of the UTF-8 bytes of the memory's `content`. It is written as lowercase hex and is 64 characters long.

The server applies no normalization, so a client can compute the same hash locally. That local hash has two uses: staleness checks, and supplying the value for a `content_sha256` precondition on update. The attribute is always populated, whichever value the `view` argument has.